**Presentation tools on surfaces without components**

The presentation tools in anthropics/commerce-agents produce payloads that a UI renders as components. Under `/scaffold-commerce-agent`, a command in the commerce-builder plugin, a surface that cannot render components still keeps these tools. It formats each payload as text. That includes `present_suggestions`, which a UI would render as chips on the composer. The command points to the plugin's commerce-ui-tools skill for this rule.